# Comparing the three key scopes used for Claude Tag Bundle plugins

An Enterprise Admin API key carries scopes, which are named permissions. Three of them matter when you manage the plugins of a Claude Tag Bundle, the object that gives Claude tools in Slack channels and workspaces. The work goes through the Bundle plugins endpoints, which get and update a Bundle's plugins. They belong to the Claude Tag API, a beta offered only to Claude Enterprise organizations.

| Scope | Purpose | Required to add a plugin? |
|---|---|---|
| `read:claude_tag` | Read a Bundle's plugins | No |
| `write:claude_tag` | Change a Bundle's plugins | Yes, and it is sufficient alone |
| `read:plugins` | Find your organization's plugin IDs | No |

A complete workflow uses all three: find an ID, read the current list, and send the new list. The addition itself depends on just the middle row. With `ANTHROPIC_API_KEY` set to a key that holds `write:claude_tag` and neither read scope, this Python call has the permission it needs:

```python
import anthropic

client = anthropic.Anthropic()

result = client.beta.organization.claude_tag.bundles.plugins.update(
    "capp_011CZkZjLP1cWxj5EtMmdgbq",
    plugin_ids=["plugin_01Mr2wP7sU3aJ8vX5cY6nS9t"],
)
```

The call replaces the Bundle's whole list, so it would also drop every plugin it doesn't name.

What makes the write scope sensitive is code execution. Once a plugin is on the Bundle, its hooks and MCP servers run in the sessions that use that Bundle. Whoever holds the key can therefore add code to Claude's sessions, and stripping the read scopes does nothing to prevent it. The safeguard is to keep the group of people who hold a `write:claude_tag` key small, whatever other scopes the key has or lacks.